Batch jobs that need very long outputs can lift the `max_tokens` cap to 300,000 in the Claude Message Batches API, which runs Messages API requests asynchronously. The higher cap comes from a beta and needs a supported model, which rules out Claude Opus 5.6 and Claude Sonnet 5.6. The beta is named `output-300k-2026-03-24`. Java SDK code sets it on the `BatchCreateParams` builder from `com.anthropic.models.beta.messages.batches` and submits through `client.beta().messages().batches()`.

```java
// request targets a supported model
BatchCreateParams params = BatchCreateParams.builder()
    .addBeta("output-300k-2026-03-24")
    .addRequest(request)
    .build();
```